`stdouttrace.WithPrettyPrint()` is the argument in the opening line of a console-printing OpenTelemetry setup for the Anthropic Go SDK. It goes to `stdouttrace.New`, which returns the exporter (the component that outputs spans) and an error to check. The remaining lines follow in sequence: a tracer provider wraps the exporter, its shutdown is deferred, the provider and the propagator are registered, and the client is created last.

```go
exporter, err := stdouttrace.New(stdouttrace.WithPrettyPrint())
if err != nil {
    panic(err)
}
provider := sdktrace.NewTracerProvider(sdktrace.WithSyncer(exporter))
defer provider.Shutdown(ctx)
otel.SetTracerProvider(provider)
otel.SetTextMapPropagator(propagation.TraceContext{})

client := anthropic.NewClient()
```